A greenhouse operator in California gives her developer two requests: a planting briefing at 6:30 each morning, local time, and a sensor check every 30 seconds.

The briefing suits a scheduled deployment in Claude Managed Agents (beta), which starts agent sessions on a recurring timetable. Its `schedule` defines a cron `expression` and a `timezone`, written `Expression` and `Timezone` in the C# and Go SDKs. The cron fields are `minute hour day-of-month month day-of-week`, and the timezone is an IANA identifier. In Python, the argument to `client.beta.deployments.create` looks like this:

```python
schedule={
    "type": "cron",
    "expression": "30 6 * * *",
    "timezone": "America/Los_Angeles",
},
```

The 30-second check cannot be expressed this way, because the finest granularity that a schedule supports is the minute level.